An animal shelter's volunteer developer downloads each pet's photo from the shelter website, encodes it and sends it to Claude to draft adoption blurbs. Since the photos are already hosted online, a URL image source in the Claude API removes those steps. The source needs only the type and the address, and in this form it carries no `media_type` or `data` key.

```python
import anthropic

client = anthropic.Anthropic()
message = client.messages.create(
    model="claude-opus-5-6",
    max_tokens=1024,
    messages=[{
        "role": "user",
        "content": [
            {
                "type": "image",
                "source": {
                    "type": "url",
                    "url": "https://platform.claude.com/docs/images/vision-example.jpg",
                },
            },
            {"type": "text", "text": "Describe this image."},
        ],
    }],
)
```

In this Python SDK call, the pet photo's address replaces the sample one. The approach is ruled out on Amazon Bedrock and on Claude Models on Google Cloud (Google managed), where the volunteer's base64 encoding step has to stay.